**I'm new to FHIR. How do I tell the server whether my multi-entry request is all-or-nothing or independent, and how is the reply labeled?**

The `"type"` field of the Bundle carries that choice. As the `fhir-developer` skill in Anthropic's Claude for Healthcare plugin shows, the request has `"resourceType": "Bundle"` and a `"type"` of either `"transaction"` (all entries succeed or all fail) or `"batch"` (entries are handled independently). An all-or-nothing request begins with these fields:

```json
"resourceType": "Bundle",
"type": "transaction",
```

The server answers with a Bundle whose type mirrors the request. A transaction that succeeds comes back as `"transaction-response"`, and a batch comes back as `"batch-response"`. A failed transaction is different: the skill's example returns an OperationOutcome resource describing the error rather than a response Bundle.